To learn which of your end customers Anthropic currently restricts or bans on the Claude API, list your user profiles and apply the `enforcement_status[]` filter, which finds those with an open restriction or ban. User profiles identify your end customers to Anthropic and live at the `/v1/user_profiles` endpoints. On a profile, the fields that reveal a restriction or ban are `enforcement_status` and `enforcement_actions`.